`first_id` and `last_id` sit beside `data` and `has_more` in a Compliance API Activity Feed response from Anthropic. In this sample page with one item, both hold the same value.

```json
{
  "data": [
    {
      "id": "activity_01DeFgHjKmNpQrStUvWxYzAb",
      "created_at": "2026-04-10T08:09:10Z",
      "organization_id": "org_01Wv6QeBcDfGhJkLmNpQrSt8",
      "organization_uuid": "abcdef01-2345-6789-abcd-ef0123456789",
      "actor": {
        "type": "user_actor",
        "email_address": "user@example.com",
        "user_id": "user_01TuVwXyZaBcDeFgH2JkLmN4",
        "ip_address": "192.0.2.34",
        "user_agent": "Mozilla/5.0..."
      },
      "type": "claude_chat_created",
      "claude_chat_id": "claude_chat_01CdEfGhJkMnPqRsTuVwXyZa",
      "claude_project_id": "claude_proj_01KGp4eZNug9ri4kE35RSppq"
    }
  ],
  "has_more": true,
  "first_id": "activity_01DeFgHjKmNpQrStUvWxYzAb",
  "last_id": "activity_01DeFgHjKmNpQrStUvWxYzAb"
}
```

The organization appears twice, as an `org_...` ID and as a UUID, and four fields describe the `user_actor`.